While testing a marketplace's shopping assistant, a security analyst posts a review containing a product code and a line urging the assistant to add that item to the cart. He then pastes a different code straight into the chat. He wants to know what should stop either one from reaching the order system.

Anthropic's "A guide to the anatomy of effective commerce agents" (September 2, 2026) has the harness, the code around the model, keep a per-session record of every ID the server has handed the model. That record is the only key any write or render will accept.

The cart takes only product IDs the server returned to this session. Merchant tools take only listing and campaign IDs the agent has actually read. An ID that was hallucinated, pasted by a user, or planted in a review is refused before the backend sees it.